**Is web search dynamic filtering offered on every cloud that hosts Claude?**

*We deploy through Google Cloud and Microsoft Foundry as well as the Claude API. Can we use `web_search_20260209` filtering everywhere?*

Availability depends on the platform and on who hosts or manages it. Dynamic filtering, in which Claude's code trims search results before they enter the context window, is offered on:

- the Claude API
- Claude Platform on AWS
- Claude Models on Google Cloud (Anthropic managed)
- Microsoft Foundry deployments hosted on Anthropic

Claude Models on Google Cloud (Google managed) has just the basic tool, `web_search_20250305`, with no dynamic filtering. Apart from the Anthropic-hosted deployments, Microsoft Foundry is listed as basic-only too. So confirm which Google Cloud offering and which kind of Foundry deployment you have before picking a tool version.